**Q: When Claude gets cut off halfway through a content block and I resume, which usage bucket does that half-finished piece land in?**

It lands in `input_tokens`. Resumable Messages (in beta) calls that piece the incomplete block, and on the resuming request that continues the turn, the incomplete block counts toward `input_tokens`.

Blocks that were already complete can be counted differently if you use prompt caching. Complete blocks up to a cache breakpoint count as cache writes or cache reads. So on a cached resuming request, expect a split: cache writes or reads for the complete blocks up to the breakpoint, and `input_tokens` for the incomplete block. None of that earlier text is counted toward `output_tokens` a second time.